**Troubleshooting: company research in Claude feels scattered**

**Symptom.** You are studying target roles and employers for a career plan in the Claude app. After a long run of separate questions, you have many fragments and are copying them into notes, trying to work out how they fit together.

**Likely cause.** The task has outgrown quick lookups. A series of short questions leaves the job of combining the answers with you.

**Fix.** Use Research, the Claude feature intended for in-depth analysis. It removes the need to piece information together by hand. Describe the whole investigation in one request, for example: "Analyze the product philosophy and competitive positioning of this music streaming company, and explain what they mean for an Associate Product Manager candidate."

**What to expect.**

- *Where it looks:* Research searches in two places, your tools and the web.
- *What comes back:* The result is a thorough report, not a brief reply.
- *How to trace it:* The report carries source citations, so you can see which material supports its statements.

**Related symptom.** You want to know where a claim about an employer came from before repeating it in a coffee chat with a product manager. Run the question through Research and follow the citations in its report.

**When this fix is unnecessary.** If you only need one quick, specific answer, Web Search, Claude's feature for finding current information online, covers it.